**One cache lifetime for the conversation, another for everything else**

Claude Code sends two kinds of traffic: the main conversation, and requests it makes outside of it. On Claude Platform on AWS (Anthropic's API reached with AWS authentication), these two need not share a prompt cache lifetime. A user might weigh a 1-hour lifetime, whose cache writes cost more, against the default of 5 minutes separately for each kind. Splitting them this way is done by choosing the TTL (time to live) yourself, an option Claude Code offers for prompt caching.